Three small projects land on Priya's desk at a consultancy in the same week: a basic viewer for a client's Linux kiosk, a desktop app that has to work on several operating systems, and a monitoring tool where every dropped frame matters. All three show Zoom video, and she needs a starting toolset for each.

The Zoom plugin's guide to the Linux Video SDK, in Anthropic's knowledge-work-plugins repository, gives a recommendation for each kind of app that renders raw video. Simple apps, such as the kiosk viewer, should use libyuv, a library that converts the SDK's YUV frames to RGB and is rated fast and simple. Cross-platform apps should use Qt together with libyuv. Performance-critical apps should use SDL2 or OpenGL, which the guide rates as very fast and fastest respectively, with the OpenGL shader being the complex choice.